A blind colleague tells a city planner that his screen reader calls the words on her generated slides a "graphic." She has also noticed captions sitting slightly to the right of the lines above them, and she needs somewhere to put her talking points.

Anthropic's `pptx` skill, in the anthropics/skills repository, covers each issue for the `pptxgenjs` library. Every `addText` call without a `placeholder` needs `isTextBox: true`. Otherwise the shape lacks `txBox="1"` and screen readers announce a "graphic" instead of a text box. The option makes no visual change. Text boxes have built-in internal padding, so `margin: 0` is needed when text must align with a shape, line or icon at the same x. Speaker notes never go in a text box on the slide. They are plain text, added once per slide:

```js
slide.addNotes("...")
```